**Worked example: naming the machine behind a containerized Claude Code session**

An engineer runs Claude Code v2.1.326 inside a Linux container on a server called `build-04` and wants OpenTelemetry metrics grouped by server. She exports these variables in the shell that starts `claude`:

```bash
export CLAUDE_CODE_ENABLE_TELEMETRY=1
export OTEL_METRICS_EXPORTER=prometheus
export OTEL_RESOURCE_INCLUDE_HOST=1
```

**Finding the values.** `OTEL_RESOURCE_INCLUDE_HOST` adds `host.name` and `host.id` as resource attributes. With the `prometheus` exporter, they show up as the `host_name` and `host_id` labels of a metric called `target_info`, so she looks there. A different metrics backend that doesn't surface resource attributes would send her to the resource block of events and traces (beta) instead.

**First surprise: the wrong name.** `host_name` isn't `build-04`. Claude Code reports the machine it runs on, and in a container that means the container's own host name.

**Second surprise: no ID.** `host_id` is absent. On Linux, Claude Code sends the unhashed contents of `/etc/machine-id`; macOS supplies `IOPlatformUUID`, and Windows supplies the `MachineGuid` registry value. Her image has no machine ID, and Claude Code drops the attribute when it can't read one.

**The fix.** She declares the name `build-04` herself in `OTEL_RESOURCE_ATTRIBUTES`. Because `OTEL_METRICS_INCLUDE_RESOURCE_ATTRIBUTES` is `true` by default, keys from that variable are attached to metric datapoints and events, so the server's name is available directly on the metrics she groups. Had someone set that switch to `false`, those keys would be left off datapoints and events.